**A pairing session: one Rust codebase, several clouds**

Noor and Felix are planning how their Rust service will reach Claude on more than one cloud with the Anthropic Rust SDK (the `anthropic` crate, in beta).

**Felix:** I ran `cargo add anthropic`. Do we have the cloud clients now?

**Noor:** Not yet. They are optional parts, like the Admin API, the OpenTelemetry spans and the mock client. Each platform has a Cargo feature, which is a build switch that you turn on with `cargo add anthropic --features <feature>`. After that you import the platform's module from `anthropic::platforms`.

**Felix:** For Amazon I would guess `aws`.

**Noor:** That one gives you the Claude Platform on AWS client. Amazon Bedrock comes from `bedrock`, which covers both `bedrock-mantle` and `bedrock-runtime`. Their modules are `bedrock_mantle` and `bedrock`.

**Felix:** Is Google Cloud split as well?

**Noor:** Yes, by who manages the offering. Claude Models on Google Cloud uses `vertex` when Google manages it and `google-cloud` when Anthropic does.

**Felix:** That leaves Microsoft.

**Noor:** Microsoft Foundry has a single feature, `foundry`, with a module of the same name.

They settle on Bedrock, the Google managed offering and Foundry, and Felix runs:

```bash
cargo add anthropic --features bedrock
cargo add anthropic --features vertex
cargo add anthropic --features foundry
```